# Questions to settle before connecting Taskaid to Claude

Taskaid is a workspace for personal tasks and daily plans that Claude can use through a connector in the Claude marketplace. These answers cover what the connection permits.

**Who decides what Claude can reach?** The user does. Claude is signed in to Taskaid with OAuth, a sign-in step in which the user approves the access being given.

**How is the connection ended?** The user can disconnect Claude from within Taskaid's Settings, at any time.

**What can Claude do to a task?** It can create one, and it can make seven kinds of update: renaming the task, editing its note, scheduling it, setting a reminder, moving it from one list to another, starring it and marking it done.

**What about lists and plans?** Claude can view the user's lists along with their notes, start a new list, rename an existing one or rewrite its note. For any day, it can read the plan and can write or edit it.

**Can Claude delete anything?** No tool in the connector deletes. The full set is `save_comment`, `save_list`, `save_plan`, `save_task`, `search_tasks`, `view_lists`, `view_plan` and `view_task`, eight tools in all.

**Can existing text still be lost?** It can be replaced. Taskaid's listing warns that "a save can replace a note or a day's plan", so asking Claude to save a new note or a new plan for a day may overwrite what was written there before.